Kwame manages software subscriptions for a nonprofit and is shutting down tools it no longer uses. Partway through closing the group's Claude Console organization, a message told him to pay first and sent him to a different page. He wondered whether he could skip it.

He can't. A Claude Console organization with an outstanding balance, meaning an amount still owed, cannot be deleted until that balance is paid. When a Console Admin goes through the deletion flow with money owing, a message prompts them to pay the balance first and routes them to the Billing page at platform.claude.com/settings/billing.

Kwame pays the outstanding balance, and only then is he able to move forward with deletion. That process starts from the red "Delete organization" button at platform.claude.com/settings/organization and ends with an "Organization deleted" confirmation in the upper right corner.